**Why MCP resource subscriptions were not stretched to carry events**

Subscribing to upstream occurrences calls for filter arguments, replay from a cursor, and delivery by poll, push or webhook. Resources in the Model Context Protocol (MCP) offer neither parameters nor cursors, because their model simply maps a URI to a representation. Bolting those features on was judged more damaging than maintaining a second mechanism. SEP-3415, the Events proposal dated 2026-10-05, accordingly created a separate `events/*` primitive, and it left undecided the idea of later merging resource subscriptions into events.